Hye-jin is writing both a Model Context Protocol (MCP) client and a server. She needs each side to tell the other which extra authorization methods it understands, and her draft uses a custom header that she made up for the purpose.

MCP already has a standard extension negotiation mechanism, and both authorization extensions, OAuth Client Credentials and Enterprise-Managed Authorization, use it. On the client side, every request carries `io.modelcontextprotocol/clientCapabilities` in its `_meta`, and the client declares the extensions it supports in the `extensions` field of that object. On the server side, supported extensions are advertised in the capabilities that `server/discover` returns. Hye-jin can drop her header, fill in `extensions` on each request her client sends, and have her server list its extensions in its `server/discover` capabilities.